Picture someone who uses an app on a tablet and a desktop, with each device holding its own tokens for the person's Claude account. The tablet's refresh fails, and an immediate new sign-in there with offline access would end whatever tokens the desktop holds. For that reason the tablet app treats the person as signed out and lets them choose to sign in. Sign in with Claude (beta) recommends this user-started sign-in after `invalid_grant` whenever tokens live on each device.